Claude Code's built-in `gh`, available from v2.1.287 on self-hosted runners that lack the GitHub CLI, sends its REST requests through Anthropic-managed git (the Anthropic git proxy). The GitHub credential is supplied on Anthropic's side, which means the runner image needs no GitHub token for it. One dependency does fall on the image: `jq` has to be installed for `--jq` to work. Self-hosted environments are in public beta on Team and Enterprise plans.